To find out whether an agent's earlier conversation was condensed during a Claude Managed Agents session, look through the session's events for a compaction notice. The platform emits one when it has summarized the history to fit context, and it attaches `pre_compaction_tokens` as an indication of how much was compressed. The event type to match on is `agent.thread_context_compacted`.